The `fallbacks` field belongs to the Claude API request and configures server-side fallback, the Claude Platform feature in which another model takes over a refused request. Its documented behavior has three parts: the rules that govern the field, the way the settings of each attempt resolve, and the way server-side fallback works alongside other features. Server-side fallback requests is the reference topic that holds these details.